New workloads have stopped starting on a media company's cloud cluster. The engineer on duty can see the dashboards but doesn't know which console page holds the cause, and every minute extends the outage.

Anthropic recounted a similar incident in "How Anthropic teams use Claude Code", published July 24, 2025. Its Kubernetes clusters stopped scheduling pods, the units in which Kubernetes runs workloads. The Data Infrastructure team turned to Claude Code, Anthropic's agentic coding tool, and fed it dashboard screenshots. Claude guided them menu-by-menu through Google Cloud's UI until they found the cause: pod IP address exhaustion, meaning the addresses available for pods had run out.

Claude then provided the exact commands to create a new IP pool and add it to the cluster. According to Anthropic, this saved the team 20 minutes during the system outage.